Priyanka runs IT for a logistics company on Claude Enterprise. The company already manages most of its workloads in its own AWS account, and her director asks whether staff can keep using the Claude desktop app while the requests run through that account.

The fit is Claude Desktop on a third-party provider, known as Claude Desktop on 3P. With Claude Enterprise, Anthropic hosts the models and stores conversation history. Claude Desktop on 3P is the alternative: the desktop app routes all model inference through a provider the organization configures, so prompts and responses both go through that provider.

Priyanka can choose from four kinds of provider: Amazon Bedrock, Google Cloud's Agent Platform (formerly Vertex AI), Microsoft Foundry, or the company's own LLM gateway. Since her company works in AWS, she plans the deployment around Amazon Bedrock.